A search query leaves the run as text, so two rules govern what may go into one, or into a fetched URL. Nothing from the person's background, kept in `intake/`, is ever included, whatever the step. The trial under forecast and its drug can be named without restriction as public facts, except when `project.json` sets `asset.public` to false, in which case the confidentiality rule given in the prompt applies. Both rules belong to the Clinical Trial Forecast skill in anthropics/life-sciences.